Exploratory engineering and autonomous work on existing code go to different tools at Delivery Hero, according to a Claude case study. Tasks on existing code that can be completed autonomously belong to Herogen, the company's own software delivery agent. New projects built from scratch, experiments with design approaches, and features that gain from exchanges between developer and model are supported by Claude Code, in what Vice President of Platform Rodrigue Schäfer called a "symbiosis between the engineer and the agent."